`ReportFindings` is a Claude Code tool for returning the results of a code review as a structured list that Claude Code can render. Every finding in the list carries a file, a summary, and a failure scenario. Claude may also attach a `category` slug to a finding, for example `correctness` or `test-coverage`, but that field is optional. Claude makes the call when active code-review instructions direct it to.